**What order should I debug `Google Cloud authentication failed` in? This is Claude Code against Claude Models on Google Cloud (Anthropic managed), and I'd rather not poke at things randomly.**

Begin with the credentials, using the same steps as for the error `Google Cloud credentials expired or invalid`. For a Google account, that means running `gcloud auth application-default login` again. For a service account key file, it means a new key.

Should the error survive that, four checks remain:

1. **Project**: the `GCP project` line in `/status` names your project.
2. **Workspace**: the `Workspace ID` line in `/status` shows your workspace ID.
3. **IAM role**: the account that runs Claude Code has `roles/claude.user` or `roles/claude.admin` on that project.
4. **Service**: `claude.googleapis.com` is enabled on that project.